Why might a screenshot attached to a Claude Enterprise chat differ, byte for byte, from the one retrieved later through the Compliance API? The retrieval delivers what claude.ai stored, and for an image that can be a processed copy instead of the uploaded bytes. The endpoint responsible is Download file content, which streams stored content as a chunked binary response and is therefore not always identical to the user's file.